Getting a summary of a single file, with its key symbols highlighted and related files suggested for further exploration, is something a Claude Code user can ask for with one slash command. The file can come from any repository. In the Sourcegraph plugin from the Claude plugin marketplace, the command that retrieves and summarizes a file this way is:

```
/sourcegraph:sg-file
```